Claude in Chrome can be given a Google Drive prompt that lists each step of the cleanup. The prompt can ask it to scan Downloads, Shared with me and the root level, create folders by project, file type or year, move files into those folders, and flag anything it is unsure about or thinks should be deleted. A final instruction adds a review step: "Before moving files: Show me your proposed folder structure and any files you're uncertain about. I'll review before you finalize."